clarity-audit-brief, a skill in Automations.app's Microsoft Clarity Skills plugin for Claude, does three things for a website behavior audit that uses Microsoft Clarity. It scopes the audit, it defines the evidence and the success metrics, and it produces a focused evidence collection plan. The plugin that contains it is listed in the Claude marketplace.